"Which of my calls actually puts our key to work?" asks an engineer at a bike-share support chatbot, whose default workspace uses a customer-managed encryption key. She is scripting the setup of addresses that receive Anthropic's alerts.

Those addresses are organization webhook endpoints, in beta on the Claude API. Creating one encrypts its `name`, `description`, and signing secret with the key, as in this Python SDK call:

```python
client = anthropic.Anthropic()

endpoint = client.beta.organization.webhooks.create(
    url="https://example.com/anthropic-webhooks",
    name="Key alerts",
    enabled_events=["external_key.failed", "external_key.recovered"],
)
```

After creation, the values follow separate rules. Any update, sent as `POST /v1/organizations/webhooks/{webhook_endpoint_id}`, encrypts `name` and `description`, even if it changes only `state` or `url`. The signing secret is encrypted again when she replaces it with `POST /v1/organizations/webhooks/{webhook_endpoint_id}/regenerate_signing_secret`. An update isn't one of the requests that encrypt the secret.